A community theater's volunteer treasurer compares equipment rental suppliers by opening each site, reading the terms, and filling in the same quote request again and again.

Claude can do that browsing for her. It can open sites, read pages, click, and fill in forms, and it has two ways to get online. One is the browser built into Claude Desktop, the Claude app for computers. The other is her own Chrome browser, which Claude uses through Claude in Chrome.

If she uses the built-in browser, Claude Desktop has to stay open, because Claude reaches that browser only while the app is running. The same limit applies to local files and to computer use, where Claude operates apps on screen. Since submitting a request sends something to a real supplier, she should stay close and review what Claude does.